**`TemporaryFileSystem=/run:ro` and `PrivateTmp=yes`**

These two lines belong to the example runner unit that starts a self-hosted Claude Code runner on a VM behind the self-hosted Agent Proxy (public beta):

```text
TemporaryFileSystem=/run:ro
PrivateTmp=yes
```

They hide the host's sockets under `/run` and `/tmp`. On the same VM, keep the runner's user out of groups such as `docker`. A runner in Kubernetes or Docker follows different rules: don't mount a host socket or folder, such as with `hostPath`, and don't use the host's network.